**Web search charges with no matching token charges**

Some Claude requests can incur standard-rate web search billing while their tokens register as zero in `amount` and even in `list_amount`. The tokens aren't free: a commitment covers them, and its fee arrives through separate billing that the beta Usage and Cost Analytics API doesn't report. Such requests remain visible on `GET /v1/organizations/analytics/usage` despite the zero on `GET /v1/organizations/analytics/cost`. They carry `service_tier: "priority"`, the mark of requests served under a Priority Tier commitment.